**`image` blocks backed by the Files API**

An `image` content block can draw on a file stored with the Claude Files API. In a Ruby `client.messages.create` call it has the same source as the block used for a PDF; only the outer `type` changes from `"document"` to `"image"`. Below, `file` is the object returned by `client.files.upload`:

```ruby
{ type: "document", source: { type: "file", file_id: file.id } } # a PDF
{ type: "image", source: { type: "file", file_id: file.id } }    # an image
```

Uploading through `client.files` requires Anthropic Ruby SDK 1.64.0 or later and no beta header.